**Can I copy retention details from Anthropic's EFS guide into our Bedrock runbook?**

*I'm writing internal ops notes for Enterprise Frontier Safeguards on Amazon Bedrock. My plan was to paste in whatever Anthropic's guide says about controls and data retention and call it done. Any reason not to?*

There is one. Enterprise Frontier Safeguards (EFS) on Amazon Bedrock is a beta offering, and while the beta lasts, some controls and data retention on Bedrock can differ from Anthropic's EFS guide. A pasted description could therefore misstate what your Bedrock deployment does. Take your list of controls and retention questions to AWS, which is the party to ask for the details, and write the runbook from its answers. Note the beta status in the runbook too.